Devon's integration tests call a shipping-rate service, and he has stored a secret for that service in his Claude Code cloud environment. He notices that the tests reach the service even though he never added its host to any list of permitted domains, and he wonders whether something is misconfigured.

This is expected. A cloud environment can store network secrets, and cloud sessions can reach the hosts listed on those secrets whichever **Network access** level the environment uses: **None**, **Limited**, or **Full**. That traffic takes a path that doesn't go through the session's network allowlist, so Devon doesn't have to repeat the host in **Allowed domains**.

There are two exceptions. Certain hosts never get the secret, and this route doesn't cover them. Also, in an organization with the unified HIPAA configuration applied, an Owner has to allow the host first, before sessions can reach it.